**Q: My agent's last message is usually a `tool_result`, sometimes an image. Does Claude let me set a cache breakpoint there, or only on text?**

Both work. On the Claude API, the `cache_control` marker, which sets a prompt-cache breakpoint, can go on any content block. Inside `messages`, that covers blocks of type `text`, `image`, `tool_use`, `tool_result` and `document`. Outside `messages`, it can sit on system text blocks and on tool definitions.

For a multi-turn agent, marking the final block of the newest turn lets the next request reuse the whole conversation so far:

```json
messages[-1].content[-1].cache_control = {"type": "ephemeral"}
```

Keep count as you add markers, because one request allows at most 4 breakpoints.